`claude_tag_credentials_not_enabled` is a `403` code from the Claude Tag API (beta, Claude Enterprise organizations only). It appears after an attempt to delete a Claude Tag Bundle's credential by an organization that can't use the credential endpoints. The message points to the workaround:

```text
Bundle Credentials are not enabled for this organization; an organization owner can delete the credential in claude.ai
```

Ask an organization owner to perform the deletion there.